# Hook behavior after Claude Code 2.1.328

Claude Code 2.1.328, released November 19, 2026, made four changes to when hooks run and what follows from them. Anyone who relies on a hook to block or rewrite something should check each one.

**Failing closed.** Command hooks and HTTP hooks could already be set so that their own failure stops the action. The release added the same setting for `mcp_tool` hooks:

```json
"onFailure": "block"
```

With this on an `mcp_tool` hook, a hook call that fails blocks the action.

**Script output in Code Mode.** In Code Mode, Claude runs scripts that make tool calls. The release stopped running UserPromptSubmit hooks on the output of those scripts, and managed hooks (the ones an admin sets in managed settings) were included in the change. Redacting that output is now the job of a PostToolUse hook that uses `updatedToolOutput`.

**Refused calls.** Managed `PostToolUse` hooks stopped firing for calls that were refused before they ran. For such a call the hook produces no log entry and cannot rewrite, block or stop. `PostToolBatch` receives most of these calls, though not all, and they are not marked as refused.

**Rewrites and the sandbox.** A PermissionRequest hook can rewrite a shell command. Version 2.1.328 changed the case where the rewritten command is one that is excluded from the sandbox: it runs outside the sandbox. An author of such a hook should compare the commands it produces with the sandbox exclusions.

Running `claude --version` shows whether an installation has reached 2.1.328.